**Writing a config validator for fallback-eligible models**

*I want our config loader to reject `fallbacks` on unsupported models. What exactly belongs in the allowlist?*

Ten models support server-side fallback, which is in beta on the Messages API. By family, they are Claude Fable 5.2, 5.1 and 5; Claude Mythos 5.2 and 5.1; Claude Opus 5.6, 5.5 and 5; and Claude Sonnet 5.6 and 5.5. As IDs in Python:

```python
SUPPORTED = {
    "claude-fable-5-2", "claude-fable-5-1", "claude-fable-5",
    "claude-mythos-5-2", "claude-mythos-5-1",
    "claude-opus-5-6", "claude-opus-5-5", "claude-opus-5",
    "claude-sonnet-5-6", "claude-sonnet-5-5",
}
```

Use that set for the requested model. The entries inside `fallbacks` follow a separate rule: each must be one of the requested model's permitted fallback models, as `claude-opus-4-8` is for Claude Opus 5.5. For a model outside the list, use client-side fallback.